**Q: How do I run the agent-sdk-workshop guided demo, and which files do I change?**

Run this from the root of Anthropic's agent-sdk-workshop repository, every time:

```bash
./workshop demo
```

Running `python 01-guided-demo/agent.py` also works. When the prompt appears, press Enter to use the default request, a briefing on the fictional company Tinplate Merchant Systems.

You edit exactly one file, `config.py`. It holds three boolean switches that turn on capabilities of the Claude Agent SDK agent, including `ENABLE_TOOLS` and `ENABLE_SUBAGENTS`, and all three are `False` by default. Leave them off for the first run. To move to the next stage, flip one switch and run the command again:

```python
ENABLE_TOOLS = True
```